**Questions and answers on Jus AI by Jus Mundi (Light Mode)**

*Where is it found, and how is it described?*
The Claude marketplace on claude.com lists it under the name Jus AI by Jus Mundi (Light Mode), and the line beneath the name reads "AI-powered global arbitration intelligence". The listing offers the option to add it to Claude.

*What does "Light Mode" refer to?*
The phrase refers to Jus Mundi's Light AI mode, which is the mode that this listing makes available. The listing characterizes that mode as "built for speed".

*How much time does Jus Mundi say it saves?*
Jus Mundi claims that research goes from hours to minutes. Its wording is "Transform research from hours to minutes without sacrificing the accuracy your practice demands." The promise therefore has two halves: research gets shorter, and the accuracy that legal practice requires is kept.

*What does Jus Mundi say it draws on?*
According to the listing, Jus Mundi pairs a curated arbitration database, which it calls the world's largest, with the agentic intelligence of Jus AI.

*Which tasks is that pairing meant to support?*
Jus Mundi names case analysis, the identification of winning arguments and the delivery of verified citations. It says these are supported across multiple jurisdictions and multiple languages.

*Whose statements are these?*
The statements about the database's size, the time saved and the accuracy retained are Jus Mundi's claims, made in its Claude marketplace listing.